**Decision guide: matching a CLAUDE.md request to the claude-md-composer skill**

The Claude marketplace plugin Claude Md Composer ships with a single skill, `claude-md-composer`. According to its description, the skill audits, composes, and refactors CLAUDE.md files so that they stay under the token budget. The description also quotes user phrases that signal when the skill should be used, and these can be matched to common situations.

- **The file needs a review.** The phrase "audit my CLAUDE.md" appears in the description and names the skill's auditing operation.
- **The file has grown too large.** A user who says "my CLAUDE.md is too long" is giving another listed cue. This complaint concerns size, and the skill's stated purpose is keeping files under the token budget.
- **A file needs to be written.** The description lists "compose a CLAUDE.md", which names the composing operation.
- **The file needs reworking.** For this case the listed wording is "refactor CLAUDE.md".

The marketplace listing cuts the description off with an ellipsis after these four phrases, so they are the visible examples and may not be the whole set.

Whichever request applies, the plugin's listing describes one method for the work, the 'recipe book, not filing cabinet' pattern. Its stated aim is memory files, meaning CLAUDE.md files, that are scannable, token-lean, and organized.